**Worked example: reading Claude Opus 5.5's answer on Apple's fiscal 2023 sales**

This walk-through follows the sample run of the Claude Cookbook recipe "Using Haiku as a sub-agent" (published March 13, 2024), which uses Python. Claude Haiku 5.5 sub-agents, the calls that do the extraction, had already processed four quarterly PDFs. Claude Opus 5.5 then got this question: "How did Apple's net sales change quarter to quarter in the 2023 financial year and what were the key contributors to the changes?"

**The "how" half.** Claude Opus 5.5 merged the four extracts into one table of quarter-over-quarter and year-over-year changes. It noted that the quarters reconcile with the reported annual figure: $117,154M + $94,836M + $81,797M + $89,498M = $383,285M.

**The "why" half.** Here the documents fell short. The Claude Haiku 5.5 extract for Q1 FY2023 answered "Not reported in this document" under key contributors, because the statements include no management discussion and analysis (MD&A), where management comments on results. Claude Opus 5.5 responded with a caveat: its contributors came from the reported category and segment numbers, and they did not represent reasons given by management.

**The chart.** The same prompt had also requested Python matplotlib code, with the instruction "Enclose the code within `<code>` tags." Those tags let the recipe's `extract_code_and_response` function locate the code in the reply text, `generated_response`:

```python
start_index = response.find("<code>")
end_index = response.find("</code>")
```

The recipe then runs the extracted code with `exec`, which it does only because this is a demo. Its warning is that model-written code should be executed in a sandboxed environment in production.